**If my prompt hook in Claude Code comes back with `"ok": true`, that approves the action and skips the permission dialog, yes?**

No. A prompt-based hook (`type: "prompt"`) sends your prompt and the hook's input data to a Claude model, which replies with a JSON decision. When that decision is `"ok": true`, Claude Code handles the action just as it would if the hook weren't there. Permission prompts still apply.

Suppose the hook is on `PreToolUse` and Claude wants to run a command that would ordinarily ask for your permission. After the model returns `"ok": true`, you are still asked. The `"ok": false` response is the one that changes the outcome, and its effect depends on the event.